The samples in `EXAMPLES`, the string of demonstration dialogues in Anthropic's Python Acme Insurance chatbot for the Claude API, cover more than plain questions and answers. Anthropic notes that such samples can include guardrails (rules on what the assistant should and should not do) and tool calls. Example 1 shows a guardrail at work: the assistant says commercial insurance is not offered. Example 5 prepares for tool use: the assistant collects vehicle and driver details before the quoting tool is used.